When an OIDC issuer trusted for workload identity federation resolves its signing keys through OIDC discovery, the key configuration that the Claude API returns holds more than a type. The sample response of the beta Create Federation Issuer endpoint lists `ca_cert_pem` and `discovery_base` alongside it, filled with placeholder strings:

```json
{"type": "discovery", "ca_cert_pem": "ca_cert_pem", "discovery_base": "discovery_base"}
```

Without a `discovery_base`, Anthropic needs to reach the issuer URL publicly over HTTPS. This three-field structure is the `jwks` object of `type` `discovery`.